**Q: I have a voucher question and need to schedule my Claude certification exam. Where in Claude Academy do I do that? Also, can anyone sign up?**

Claude Academy doesn't handle it. Exam scheduling, exam access, vouchers and any credential earned by exam all fall under the Claude certification program, a paid, proctored program in which Pearson delivers the exams and the credential is issued through Credly. Take those questions to that program.

It isn't open to everyone, either. Only companies in Anthropic's partner program can use it, and they reach it through the partner training site, anthropic-partners.skilljar.com. What Academy itself offers is free completion badges, earned by passing course quizzes on academy.claude.com.